**Reviewing a colleague's Claude API setup, and the federation rule matches `system:serviceaccount:*`. How much does that really let in?**

The whole cluster. In Workload Identity Federation (WIF), a federation rule decides which Kubernetes tokens can be exchanged for Anthropic access tokens. Each token's `sub` claim has the form `system:serviceaccount:<namespace>:<service-account>`, and a trailing `*` makes `subject_prefix` a prefix match. So `system:serviceaccount:*` matches every service account, and any pod can obtain a federated Anthropic token.

Ask for the `match` block to be locked to the narrowest scope that fits the use case. For a single worker, that looks like this:

```json
"match": {
  "subject_prefix": "system:serviceaccount:inference:inference-worker",
  "audience": "https://api.anthropic.com"
}
```

This version names one namespace and one service account, and it also requires an audience.